`ant auth login` signs you in to the Claude API through the `ant` CLI.

```bash
ant auth login
```

The command opens your browser. On your first sign-in you select an organization, if you belong to more than one, and then a workspace. Afterwards the CLI stores an access token on your computer for the workspace you selected.